The ZIP download on the standalone Claude Design site is the way to keep anything that can't be moved into Claude. Anthropic's changelog entry of December 1, 2026 says the item's owner is the one who downloads it. The download has to happen before December 14, 2026, the date on which claude.ai/design closes.